"Answer in one paragraph" is more effective with Claude than "answer in 75 words", because LLMs count tokens instead of words. Sentence limits share that advantage over exact word counts and word count limits. A prompt can also simply instruct Claude to be concise or to reduce its verbosity when replies run too long. These instructions make up the Claude API latency tip of asking for shorter responses.